"Set benchmarks for the progress that matters to you" is a section of the Claude Academy course AI Fluency for Scientists (beta). It gives you a repeatable way to measure whether AI is improving at the tasks you care about, and to decide in advance what you will do when it is. You finish with your own benchmark, which tells you in minutes whether a new model is better at your work.